For a 5-minute preflight and debugging checklist on a Zoom Contact Center iOS integration, the Zoom plugin in `anthropics/knowledge-work-plugins` provides `RUNBOOK.md`. Four more files sit alongside it, each in a folder named for its kind of content: `concepts/sdk-lifecycle.md`, `examples/service-patterns.md`, `references/ios-reference-map.md` and `troubleshooting/common-issues.md`. All five support the same skill and are linked from its `SKILL.md`, and that skill is `contact-center/ios`.